Most downloaded Claude Desktop updates install before any deadline, once 10 minutes pass with no window in use and no task running. If the deadline does arrive, a task in progress on the device or an unresponsive update server postpones the forced restart. A Mac outside third-party (3P) deployments whose keychain remains locked, and which is locked or idle, sees Claude close rather than restart. All of this is true with or without a value for the deadline key, `autoUpdaterEnforcementHours`, which applies when auto-updates are enabled.